For months, Dana's invoicing server has let her colleagues in with one fixed secret string sent on every request. Now her company wants the app listed publicly for Claude users, and she wonders whether that sign-in method can stay.

It cannot. The directory checklist in the `build-mcp-app` skill, from the `mcp-server-dev` plugin in anthropics/claude-plugins-official, says static bearer tokens are for private deployments only and block listing. A remote MCP app, meaning an MCP server with in-chat widgets, must use one of two options when it is submitted to the Claude connector directory. The first is OAuth, through either the DCR or the CIMD flow. The second is `none`, also called authless, which the checklist accepts for public-data servers. The checklist treats auth as a hard review criterion, so Dana replaces the static token with OAuth before submitting.